`Anthropic\Beta\Messages\BetaStopReason` is the import needed to detect a cut-off response in the PHP SDK's tool runner, a beta helper that loops over Claude API tool calls. When `$message->stopReason` matches its `MAX_TOKENS` value, the code breaks if the budget has reached the ceiling (8192 here) and otherwise doubles it. Calling `setMessagesParams()` discards the truncated message, and the next iteration retries with the larger budget.

```php
use Anthropic\Beta\Messages\BetaStopReason;

$maxTokenCeiling = 8192;

foreach ($runner as $message) {
    if ($message->stopReason === BetaStopReason::MAX_TOKENS->value) {
        $current = $runner->getParams()['maxTokens'];
        if ($current >= $maxTokenCeiling) {
            break;
        }
        $doubled = min($current * 2, $maxTokenCeiling);
        $runner->setMessagesParams(['maxTokens' => $doubled]);
    }
}
```